**Q: I figured PKCE was off on the Claude apps gateway since we registered it as a confidential client with a secret. How do I enable it?**

It's already on. The Claude apps gateway sends a PKCE (Proof Key for Code Exchange) challenge, using the S256 method, on the authorization request to your identity provider by default. The controlling key is `use_pkce` in the `oidc` block of `gateway.yaml`, and its default is `true`, so you can omit it.

Set it to `false` only if your identity provider rejects PKCE for this confidential client:

```yaml
oidc:
  use_pkce: false
```

Use this key for the change, because PKCE is among the gateway-managed parameters that `extra_auth_params` cannot override.